`betas` is an optional List of String argument on the Anthropic Terraform provider's `anthropic_beta_bedrock_agent` data source, which retrieves a Managed Agents agent on Amazon Bedrock. Its values are sent in the `anthropic-beta` header. They are additions: `managed-agents-2026-04-01` is always sent, and the values in the provider's own `betas` are sent as well.

```hcl
data "anthropic_beta_bedrock_agent" "example" {
  agent_id = "<agent ID>"
  betas    = ["<beta value>"]
}
```